Two install credentials were issued while a law-firm software vendor set up its MCP tunnel in Claude Enterprise, one for a first attempt and one for a retry. The developer had the second one revoked and considers the matter closed.

Two gaps remain. These credentials are setup tokens, and the cleanup is done once per token, so the first one needs it too. Revocation also undoes nothing that a token already did: a certificate authority (CA) that it added stays on the tunnel.

For each token, an Owner revokes it under **Setup tokens** on the tunnel's page if that hasn't happened yet. The developer prints the CA fingerprint of every install of the tunnel. The Owner then compares those fingerprints with **Certificates** on the same page. A tunnel for which no setup token was ever created skips these steps entirely.